Marta leads a small team that maintains an internal ordering app built on OpenUI5. Her developers have started using Claude for day-to-day coding, and she wants to know whether there is an add-on made specifically for their framework, so that the help they get fits the kind of code they write.

The Claude marketplace lists a plugin named UI5 at claude.com/marketplace/plugins/ui5. Its listing describes it as a "SAPUI5 / OpenUI5 plugin for coding agents" and also as a "SAPUI5 / OpenUI5 plugin for Claude." Both names appear in the description, so the plugin applies to Marta's OpenUI5 app and would equally apply to a project written with SAPUI5.

To look into it, Marta opens the UI5 page in the Claude marketplace. That page has an install option and a "View source" link to the plugin's source, which she can read before her team adopts it.